# Scenario: the first click of a batch goes wrong

An application gives `claude-opus-5-6` the computer use toolset (`computer_toolset_20260801`) on the Messages API. One response carries a batch, that is, several `tool_use` blocks in a single turn. Each block keeps its arguments in `input`:

| `id` | `name` | `input` |
|---|---|---|
| `toolu_A` | `left_click` | `{"coordinate": [512, 742]}` |
| `toolu_B` | `type` | `{"text": "pictures of cats"}` |
| `toolu_C` | `screenshot` | `{}` |

The ids are shortened for readability. The click takes a coordinate, the typing action takes text, and the screenshot takes an empty object.

Suppose the virtual machine's input driver errors out on the click. Typing anyway would send the text to whatever had focus before, because `type` relies on the click ahead of it. Blocks run sequentially in `content` order, and the first failure ends execution.

Ending execution does not end the reply. A request that leaves any block unanswered comes back as an `invalid_request_error`, so all three need results:

```json
{
  "role": "user",
  "content": [
    {"type": "tool_result", "tool_use_id": "toolu_A", "toolset_name": "computer",
     "is_error": true, "content": "Click failed: the input driver did not respond."},
    {"type": "tool_result", "tool_use_id": "toolu_B", "toolset_name": "computer",
     "is_error": true, "content": "Not executed: an earlier computer action in this turn failed."},
    {"type": "tool_result", "tool_use_id": "toolu_C", "toolset_name": "computer",
     "is_error": true, "content": "Not executed: an earlier computer action in this turn failed."}
  ]
}
```

The application writes the first message in its own words. The other two must match the halt text exactly; the browser use tool has a different one. Had any action succeeded before the failure, it would have received its ordinary result. Claude reads this outcome and makes a new plan on its following turn.